**Q: How does Claude Mythos 5.2 fit into advisor pairings? I can't tell whether it's flexible or restrictive.**

It depends on the role, and Claude Fable 5.2 follows the same pattern. The Claude API's advisor tool (beta) has an executor, set in the top-level `model` field, that does the work, and an advisor, set in the tool definition, that gives it guidance.

As executors, Mythos 5.2 and Fable 5.2 are the most restrictive. They accept just two advisors, `claude-mythos-5-2` and `claude-fable-5-2`. Anything else, including `claude-mythos-5-1` or `claude-opus-5-6`, causes a `400 invalid_request_error`.

As advisors, they're the most flexible. Every executor in the compatibility lists supports both, from Claude Haiku 4.5 and Claude Sonnet 4.6 up to Mythos 5.2 and Fable 5.2 themselves.